**After adding a model under an unfamiliar ID, price it**

A session budget on a self-hosted Claude Managed Agents server requires a price for every model that the session has. Consider a model added or mapped as `acme-sonnet`. The ID doesn't begin with a known model's ID, so the operator must price it before its sessions can have budgets. These lines charge $3 per million input tokens and $15 per million output tokens:

```yaml
pricing:
  models:
    acme-sonnet:
      input: "3"
      output: "15"
```

The setting they fill in is `pricing.models`.